Anthropic's guide "The AI investment firm" describes two things leading firms do so that evals on a newly released model run smoothly. They keep their skills current, skills being the sets of instructions Claude follows, and they connect Claude to their data providers and internal systems. Evals are the scored tests the firms use to compare the new model's work with the current model's.